An idle session with an unfinished run is a normal combination in Claude Managed Agents (beta). It happens when a workflow run, the execution of an agent-written program that coordinates many agents, has been paused: the session has no running run to keep its status at `running`. Treat the job as incomplete until that run actually ends. When the cause is the session hitting its budget, the stop reason on the idle is `budget_reached`.